# Measuring a plugin with `claude plugin eval`

Claude Code v2.1.269 and later can test a plugin against its eval cases and report scored results:

```bash
claude plugin eval [target] [options]
```

Each case runs several times in an isolated session with the target plugin loaded. By default the case also runs without the plugin, so the report can show the difference between the two. These two conditions are called arms. The option `--runs <n>` fixes the number of runs per case in each arm; left unset, the count comes from the case's own `runs` value, or 3 if it has none. Scoring against the no-plugin baseline is controlled by `--ablation <mode>`, which takes `none` or `with-without` and is decided per case when you don't pass it.

Sessions run one at a time by default. `-j, --concurrency <n>` allows from 1 to 8 at once, and they all draw on your rate limit.

The target says what to evaluate, and it falls back to the current directory. It can be any of these:

- a plugin directory
- one `prompt.md` or `case.yaml` file
- an installed plugin, written `name` or `name@marketplace`
- `name@skills-dir`
- `name@inline`, for a plugin folder loaded with `--plugin-dir`, which requires Claude Code v2.1.349 or later

Less common options include `--case`, `--tag`, `--output-dir`, `--report`, `--allow-real-servers`, `--keep-temp`, and `--verbose`. Running `claude plugin eval --help` prints the complete set.